Reviewing request logs for a toy retailer's back-office assistant, Olumide sees a caching marker on every outgoing call but cannot find it in the saved conversation. He also wants to confirm whether the analysis step uses the same thinking settings as the main chat.

Both observations match the design of `merchant_agent_runtime`, the merchant agent's Messages API loop in Anthropic's `commerce-agents` repository. Each model call carries a cache breakpoint on the newest persisted message, a behavior named `rolling_conversation_cache`. The breakpoint is placed on the outgoing request only, which is why the stored conversation never shows it. For thinking, every call sends thinking in `thinking_mode` at `thinking_effort`. That includes calls made by the analysis delegate, the loop behind the `run_analysis` tool, so the answer to Olumide's second question is yes.